**I assumed I could let people log in to AWS from inside Claude Desktop when we're on Bedrock Mantle. Isn't that what the SSO start URL is for?**

That is the key's purpose, but it does nothing on Mantle. In Claude Desktop on 3P (third-party inference), `inferenceBedrockSsoStartUrl`, a string shown as **AWS SSO start URL** and available since 1.6259.0, turns on in-app AWS sign-in without needing the AWS CLI. You set it along with three companions: `inferenceBedrockSsoRegion`, `inferenceBedrockSsoAccountId` and `inferenceBedrockSsoRoleName`.

The Bedrock Mantle provider ignores every `inferenceBedrockSso*` key, because it authenticates with a bearer token only. If you need per-user IAM Identity Center authentication, switch to the standard Amazon Bedrock provider.